**How a custom component gets its data and triggers actions**

A React component built for the email agent demo in anthropics/claude-agent-sdk-demos needs two things from the UI State system: the data to draw and a way to start an action. The data arrives in the `state` prop. Actions start through `onAction(actionId, params)`, where `actionId` is a string and `params` is a `Record<string, any>`.

```typescript
export const MyComponent: React.FC<ComponentProps<MyState>> = ({ state, onAction }) => (
  <button onClick={() => onAction('update_my_state', { name: 'New item' })}>
    Count: {state.count}
  </button>
);
```

Both props come from the generic interface `ComponentProps<T>`, imported as a type from `./ComponentRegistry`.